**I'm new to this API and just saw `chat_cowork_unified_metrics` in a response. What is it, and is it always there?**

That object holds usage from Chat and Cowork unified, the experience that brings Cowork's features into claude.ai chat. The Claude Enterprise Analytics API reports most of that activity under its own product value, `chat_cowork_unified`, instead of under `chat` or `cowork`. You'll find the `chat_cowork_unified_metrics` object in user activity and in skill, connector, and plugin usage.

It isn't always present. On deployments that do not offer Chat and Cowork unified, its fields are left out of the response, so check that the object exists before reading from it. Note the word "most": some activity from these users, such as voice mode, can still be reported under chat or Cowork.